**403 on an EFS marking request: expected or escalated**

A 403 error on the request that marks a customer as eligible for Enterprise Frontier Safeguards (EFS) has two readings. Where customers apply to Anthropic directly, the platform doesn't mark customers or get the eligibility list, so the 403 is expected and needs no fix. The 404 on the newest list version is expected there too. In any other setup, ask your Anthropic account team about the 403.